**Release status of Enterprise Frontier Safeguards**

EFS, short for Enterprise Frontier Safeguards, is in beta on Claude Platform on AWS. A customer uses it under the agreement it has with Anthropic. Examples of such agreements are the Internal use only terms, the Commercial Terms of Service, and the Service Specific Terms. The feature is configured in the Claude Console and turned on for individual workspaces.